**Cutover: how a rotated key takes over checkpoint signing**

A cutover is the form a key rotation takes in the Access Transparency transparency log (Compliance API, beta): from some checkpoint on, the new key signs new checkpoints in place of the key it replaces. When the rotation is planned, `log_keys`, the array served by `GET /v1/compliance/transparency_log/keys`, shows the new key ahead of its first signature. Earlier keys remain in the array, and a checkpoint saved before the rotation therefore continues to verify.